**How does `CronScheduler` in the email-agent demo decide what to schedule, what does it emit, and how do I shut jobs down?**

`CronScheduler` is a TypeScript class in `ccsdk/cron-scheduler.ts` of the Claude Agent SDK email-agent demo, built on `node-cron`. For each `{ listenerId, cron }` schedule it looks up the listener and creates a job only if that listener exists and its `config.event` is `"scheduled_time"`. Any other schedule is left unscheduled. On each run the job passes the event to the `ListenersManager`:

```typescript
await manager.checkEvent("scheduled_time", {
  timestamp: new Date(),
  cron: schedule.cron
});
```

The payload carries the current time and the cron expression. To stop a single scheduled job, call `stopJob(listenerId)`. To stop every job, call `stopAll()`.